**Can I register an alias ARN or a multi-Region key?**

*I usually reference KMS keys by alias, and our standard is multi-Region. Can I paste the alias ARN when adding a CMEK key on Claude Platform on AWS?*

Neither will be accepted. When you add a customer-managed encryption key (CMEK) on Claude Platform on AWS, Anthropic turns away alias ARNs, and it turns away multi-Region keys too. Supply the key's own ARN, and make sure the key is single-Region.

Giving the key an alias such as `anthropic-cmek` is fine; just don't enter the alias ARN in **KMS key ARN**. To get the right value, open the key under **Customer managed keys** in the AWS KMS console and copy its ARN, or take `KeyMetadata.Arn` from the `aws kms create-key` output.